Months after setting up the Employment Legal plugin for Claude, Devika learns that the attorney who received escalated matters has left her hospital system and a colleague has taken over. Only one name has changed, and she does not want to repeat the whole setup conversation to fix it.

The plugin's customize skill is meant for this case. It gives guided customization of the employment practice profile and lets a user change one thing without re-running the entire cold-start interview, which is the plugin's initial setup. Items that can be adjusted include the jurisdictional footprint (where the company has employees), the risk posture and the escalation contacts. Devika uses customize to replace the escalation contact. If the hospital system later hires in another state, the same skill lets her adjust the footprint.